A cloud engineer at a retailer uses Claude Platform on AWS and has been asked to remove one outdated revision of a product-description skill. The command a colleague shared targets `api.anthropic.com` with a bearer token, while her shell holds AWS credentials.

On Claude Platform on AWS, the Delete Skill Version call goes to a regional AWS host, is signed with SigV4, and includes a workspace ID header:

```bash
curl https://aws-external-anthropic.$AWS_REGION.api.aws/v1/skills/$SKILL_ID/versions/$VERSION \
    -X DELETE \
    -H 'anthropic-version: 2026-10-21' \
    --aws-sigv4 "aws:amz:$AWS_REGION:aws-external-anthropic" \
    --user "$AWS_ACCESS_KEY_ID:$AWS_SECRET_ACCESS_KEY" \
    -H "x-amz-security-token: $AWS_SESSION_TOKEN" \
    -H "anthropic-workspace-id: $ANTHROPIC_AWS_WORKSPACE_ID"
```

The region appears twice, once in the hostname and once in the `--aws-sigv4` value. The access key ID and secret go to `--user`, the session token goes in `x-amz-security-token`, and the workspace goes in `anthropic-workspace-id`. `SKILL_ID` and `VERSION` select the skill and the version to delete.